At a game studio, the QA coordinator Marcus sees severity written a dozen ways: "urgent", "high-ish", "blocker!!", "sev 2". He keeps a cheat sheet to translate them and would rather have a fixed list of choices in the tool that escalates player reports.

The email-agent demo in `anthropics/claude-agent-sdk-demos` shows how to do that. Its actions are one-click chat operations defined by TypeScript templates, and each template describes its inputs with a JSON schema called `parameterSchema`. In the Actions Specification (v2) example `forward_bugs_to_engineering`, the `priority` parameter is restricted with `enum` to four values:

```typescript
priority: {
  type: "string",
  description: "Bug priority level",
  enum: ["P0 - Critical", "P1 - High", "P2 - Medium", "P3 - Low"]
}
```

Each value is the full string, with both the code and the word, such as "P1 - High" rather than "P1". Marcus can adopt this list in place of his cheat sheet.